Lucia built a price-lookup function for a travel agent and exposed it to Claude as her own tool. When Claude asks for six cities in one turn, the lookups run one at a time and the customer waits, even though the function changes nothing.

In the Claude Agent SDK, custom tools default to sequential execution, which explains the queue. To enable parallel execution for a custom tool, she sets `readOnlyHint` in the tool's annotations. The field name comes from the MCP SDK, and both the TypeScript and the Python Agent SDK use it with that same spelling, so Python developers also write `readOnlyHint` in camel case. It fits Lucia's lookup because the function only reads. The SDK runs tools that modify state sequentially to avoid conflicts, whereas read-only tools requested in a single turn can run concurrently.